Claude Fable 5.2 and Claude Mythos 5.2 share the same size limits on the Claude API. Each has a context window of 1M tokens, a figure that is both the default and the maximum. Each can produce up to 128k output tokens. For tokenization, both models use the tokenizer that Anthropic introduced with Claude Opus 4.7.